**Tools still work, so why worry about a hung rollout?**

*My Helm upgrade of our Claude Enterprise MCP tunnel hasn't finished, but users notice nothing. The new pod has a status I can't match to any listed fix.*

The old pods are carrying the traffic, and they serve only until they restart. Correct the stalled rollout immediately. Diagnose it from the status of a new pod, not an old one. When that status has no specific fix, ask Kubernetes for details:

```bash
kubectl -n mcp-tunnel describe pod <pod>
```

Correct whatever the output names, and then apply the change. Use your own install name in the command if it isn't `mcp-tunnel`.